**`io.modelcontextprotocol/subscriptionId` in MCP resource notifications**

`io.modelcontextprotocol/subscriptionId` is a key in `params._meta` of resource notifications in the Model Context Protocol (MCP), specification version 2026-07-28. It appears on `notifications/resources/list_changed`, which reports a change in the list of available resources, and on `notifications/resources/updated`, which reports a change in a watched resource. The updated notification additionally carries the changed resource's `uri`:

```json
{
  "jsonrpc": "2.0",
  "method": "notifications/resources/updated",
  "params": {
    "_meta": { "io.modelcontextprotocol/subscriptionId": 4 },
    "uri": "file:///project/src/main.rs"
  }
}
```